# Downloading one version of an eligibility list from the Claude API

Eligibility lists on the Claude API come in versions, and each version has a file. The Download Eligibility List endpoint retrieves that file for a single version:

```
GET /v1/user_profiles/eligibility_lists/{eligibility_list_id}/content
```

Access is restricted. A platform can call this endpoint only if Anthropic has approved it for the purpose.

The name of the path parameter can mislead on a first reading. `eligibility_list_id` is a string, and its value is the ID of the version whose file you want. These IDs take the form `elst_...`. One request therefore returns one version's file, and a different version needs a request with that version's own ID.

The endpoint is in beta. A beta endpoint on the Claude API is called with a named value in the `anthropic-beta` header, and for this endpoint every request must send `platform-efs-attestation-2026-11-05`.

A complete request to the Claude API, written with curl and authenticated with an API key as a bearer token, looks like this:

```bash
curl https://api.anthropic.com/v1/user_profiles/eligibility_lists/$ELIGIBILITY_LIST_ID/content \
    -H 'anthropic-version: 2026-10-21' \
    -H 'anthropic-beta: platform-efs-attestation-2026-11-05' \
    -H "Authorization: Bearer $ANTHROPIC_API_KEY"
```

Here the shell variable `ELIGIBILITY_LIST_ID` holds the `elst_...` value, and `ANTHROPIC_API_KEY` holds the key. The URL ends in `/content`, after the version ID, and no request body is sent.